An import error stopped a beekeeping cooperative's honey-yield report. The agent's script began with `import pandas`, and the agent had launched it with `python3.10` because a comment in the repository named that version.

The cause is how Python is laid out in Claude Managed Agents (beta) cloud sandboxes. Four versions are present, but only the default one carries the common libraries. The `python3` command runs Python 3.11, and NumPy, pandas, Matplotlib, openpyxl, python-docx, python-pptx and pypdf are installed for it alone. Python 3.10, 3.12 and 3.13 run by their own commands, such as `python3.12`, without those libraries pre-installed.

The quickest fix is to use the default interpreter:

```bash
python3 yield_report.py
```

This layout applies to `cloud` environments. Self-hosted sandboxes contain whatever your worker provides.